What a deal team ideally gets back from Claude, after asking it to value an acquisition target using Databricks data, is a report with a valuation range, a recommended offer price, and citations to the sources behind that recommendation. To produce it, Claude might merge three earlier outputs: market comparables retrieved with Genie's SQL queries, leverage scenarios from a firm-defined Unity Catalog function, and documents found by AI Search. That merge also yields a recommended capital structure and relevant precedents, and it forms the synthesis step of a Databricks deal valuation workflow.